Hannah administers desktops for a manufacturing company whose LLM gateway rejects requests that ask for the provider's Auto mode review. She switched off the server-side checks earlier, but the built-in safety check has since ended, and turns in Claude Desktop on third-party (3P) are failing again. The gateway fix is still some way off.

Setting `inferenceGatewayAutoModeServerChecks` to `false` alone works only until the built-in safety check ends. The workaround that still holds afterward takes two settings and a restart. Hannah turns off **Allow Auto mode** (`autoModeEnabled`), turns off **Server-side Auto mode checks** as well, and then has users quit and reopen Claude Desktop. She should warn staff about the cost: turning off **Allow Auto mode** removes Auto mode from both tabs, Code and the Claude tab. These steps stop the failures until the gateway meets the review's requirements.